**Start clean, keep state, or answer a waiting script**

Three situations come up when sending requests with programmatic tool calling on the Claude API, which needs the code execution tool at `code_execution_20260120` or later. An unrelated task can begin in a new sandbox, so nothing has to be passed back. A follow-up that depends on earlier state should reuse the previous sandbox. A request sent while Claude's script is paused for a tool result has no option, since the API rejects it unless it identifies the sandbox. The value involved is the container ID, for example `container_xyz789`, sent in `container`.